**Bundling instructions with supporting files in a Claude Code plugin**

Guidance that comes with scripts, references, examples or assets can be packaged in a Claude Code plugin as a skill, with the supporting files in subdirectories. Every skill gets a separate folder under `skills/`. One file in that folder carries the instructions, preceded by YAML frontmatter giving a `name`, a `version` and a `description` of when to use the skill. Claude Code discovers and loads that file automatically, and its name is `SKILL.md`. The `plugin-structure` skill of the plugin-dev plugin gives this example:

```
skills/api-testing/SKILL.md
skills/api-testing/scripts/test-runner.py
skills/api-testing/references/api-spec.md
```